Starting Claude Code with `--bg` or with `--worktree --tmux` meant that the initialize request was never read, so a session that should have used it began without the fields in that request. Version 2.1.326, released November 16, 2026, replaced that incomplete start with a refusal. The flag it refused alongside `--bg` or `--worktree --tmux` was `--await-initialize`.